**Dropping the prefix when moving a count off Amazon Bedrock**

A Claude token-counting body copied from the Amazon Bedrock sample names its model with a leading `anthropic.`, as in `anthropic.claude-opus-5-5`. The samples for other cloud platforms write the ID without that lead-in. Whether the target is Microsoft Foundry, the Google managed route of Google Cloud or the Anthropic managed route of Google Cloud, the sample request body reads:

```json
"model": "claude-opus-5-5"
```

On those three platforms, the ID shown for counting input tokens is plain `claude-opus-5-5`.